A math-tutoring startup needs an upper bound on what one answer can cost. The developer turned Claude's effort down and assumed that would fix the token count, but usage still varies from problem to problem.

In the Claude API, `effort` guides how deeply Claude thinks without promising any particular number of tokens. The hard ceiling on thinking costs comes from `max_tokens`. That parameter limits a request's entire output, counting thinking and the visible response text together, so its value has to leave space for the reasoning and for the worked solution that the student reads.

When output reaches the limit, the response ends and reports:

```text
stop_reason: "max_tokens"
```

The tutoring app can check for that value to recognize an answer that was cut off at the cap. If it shows up often, `max_tokens` is too tight for thinking and text combined.